**One check, two other messages**

Two students sit side by side in a lab. Hana pasted a key into `ANTHROPIC_API_KEY` and sees `Invalid API key`. Ben signed in earlier with `/login` and sees `Not logged in`. A single Claude Code check can produce both: before sending, it looks for characters that HTTP request headers can't carry, such as a line break.

When the check catches a bad `ANTHROPIC_API_KEY`, Claude Code reports `Invalid API key` with a trailing description of the problem:

```text
Invalid X-Api-Key header value from ANTHROPIC_API_KEY: it contains a line break at character 41 (120 characters on 2 lines).
```

That description tells Hana the API never saw her key, so she re-sets the variable and retypes around that position. When the check catches a bad saved `/login` credential, Claude Code reports `Not logged in` instead. Ben runs `/login` to save a fresh credential.